Helga's pull request to a Model Context Protocol (MCP) repository was turned down by the person who owns that area, and she believes the reasoning is wrong. Appealing to the same person again seems pointless.

SEP-2148, the MCP Contributor Ladder (a Specification Enhancement Proposal created 2026-01-15, Final status), has an escalation matrix with a row for this. A disagreement with a Maintainer decision goes first to a Core Maintainer and second to a Lead Maintainer, with a timeline of 7 business days. The same route and the same 7 business days apply to a disagreement with a Working Group Lead or an Interest Group Facilitator. A Core Maintainer disagreement is handled differently: it goes to the Lead Maintainer, has no second escalation, and carries a timeline of 10 business days. Helga's case starts with a Core Maintainer.